The head of IT at a logistics company wants the warehouse operations manager to control the shared Claude spending for his own team and no other team.

Shared team spending on Claude Enterprise plans is handled by pooled group budgets, which are in beta and give a group one shared monthly amount. They are set in Organization settings > Usage by Primary Owners, Owners, and custom roles that have the Billing permission set to "Can manage."

A custom role with that permission would let the manager set his team's pool, but it would not confine him to it. The Billing permission applies across the whole organization, so during the beta anyone who can edit one group's pooled budget can edit every group's pooled budget. If the head of IT wants to avoid granting that reach, someone who already has the access can make the change for the team.